Two tools in Farid's MCP server for a veterinary practice overlap: one searches appointments and the other fetches a single one. He documented the difference carefully in code comments above each function and left the registration text at a few words. He asks whether those comments reach the model at all.

They do not. According to the mcp-builder skill's Node/TypeScript guide for MCP SDK v2, JSDoc comments are not extracted. The tool's `description`, set when the tool is registered with `registerTool`, is what the model reads to decide when and how to call it. The guide lists what it should contain: what the tool does, what it returns, when to use a sibling tool instead, and one or two example requests. Farid moves his explanation into each `description`, so the search tool's text names the single-appointment tool and says when that one is the better choice.